"I have scheduled the morning report" is a false statement that no skill in Claude for Manufacturing says, since skills are barred from claiming to schedule themselves or from reporting that a scheduled run took place. Calling the run overnight, or safe to run unattended, is permitted, because the intended cadence governs the production-day boundary, the freshness banner and the fallback date range. These limits on claims are set in the Anthropic plugin's `shared/scheduling.md`.